An MCP client might send task metadata to a server that cannot run that type of request as a task. In the original tasks design for the Model Context Protocol, the outcome is an ordinary one: the metadata is disregarded, the request is handled as usual, and the result arrives in the response to the original request. This fallback for task-augmented requests was described in SEP-1686 (Tasks), created 2025-10-20, now preserved as a historical record of the experimental tasks feature in the `2025-11-25` specification.